Gambit Robotics' device is a custom hardware platform for the kitchen. It includes an RGB camera, a thermal camera, and a microphone and speaker. According to Anthropic's case study on the company, Claude processes all of this so that the device can guide users through any recipe, wherever the recipe comes from, in real time.